**Q: Have a role ID. Need what it's allowed to do. Anthropic TypeScript SDK. Which call?**

Use `client.organization.rbacRoles.permissions.list`. In the Anthropic TypeScript SDK, permissions are a resource nested under an organization's RBAC (role-based access control) roles. Pass the role's ID first and a params object second:

```ts
const permissions = await client.organization.rbacRoles.permissions.list(
  rbacRoleID,
  { ...params },
);
```

The call sends GET /v1/organizations/rbac_roles/{rbac_role_id}/permissions and returns an `RBACRolePermissionsPageCursor`. It is a different method from `client.organization.rbacRoles.retrieve(rbacRoleID)`, which returns the `RBACRole` itself. When you don't have the ID yet, `client.organization.rbacRoles.list({ ...params })` lists the organization's roles.